**Does a `wag` credential take priority over other credential types when two of them match the same MCP server?**

It has no separate rule set. A `wag` credential, the vault entry for a workload authorization grant (beta in Claude Managed Agents), follows the same rules as other MCP credentials. That holds in both overlap cases: duplicates inside a single vault, and matching credentials spread across several vaults that a session references.

Whatever you already know about overlapping MCP credentials in vaults therefore carries over unchanged. Keep in mind that a session uses one credential for each server URL. If you have separate accounts behind one URL, reference only the vault for the account you want.